**Why doesn't `**/config.json` copy files out of my ignored `vendor/` folder?**

My `.worktreeinclude`, the list of gitignored files Claude Code copies into new worktrees, has `**/config.json`. The whole `vendor/` directory is gitignored, and nothing from it arrives.

Patterns beginning with `**/` have limited reach into a directory that's ignored as a whole. Claude Code copies from such a directory only if the directory itself matches the pattern, or, from v2.1.239 on, if the first name following `**/` appears among the names in the directory's path. So `**/.claude/skills/*.md` works for an ignored `.claude/`, because its first name is `.claude`.

Your pattern's first name is `config.json`, which doesn't match `vendor`. Name the directory explicitly:

```text
vendor/**/config.json
```